Exploring New York City budgets and spending from Claude can draw on four tools whose names start with `akil_budget_`: `akil_budget_changes`, `akil_budget_comparison`, `akil_budget_measures` and `akil_budget_proposal`. Alongside them are `akil_capital_projects` and `akil_borough_president_funding`. These six tools belong to Akil — New York City, a marketplace plugin that provides read-only access to public records.